**Webinar reports in Zoom have their own scopes, separate from the meeting ones, correct?**

Correct. The partner-built Zoom plugin in the anthropics/knowledge-work-plugins repository lists five webinar-specific report scopes in its granular OAuth scopes reference, the file that pairs Zoom API endpoints with permission strings. Webinar detail reports use `report:read:webinar`, and webinar participant reports use `report:read:list_webinar_participants`. For webinar poll reports the scope is `report:read:list_webinar_polls`, for the webinar Q&A report it is `report:read:webinar_qna`, and for the webinar survey report it is `report:read:webinar_survey`. All five are given with an `:admin` or `:master` suffix, as in `report:read:webinar:admin` and `report:read:webinar:master`.